Lena, a backend engineer, volunteered to make the PagerDuty key for her organization's Claude Tag setup. When she opened PagerDuty, the general-access option she expected was missing, and she could only see User Token keys.

Her PagerDuty role explains it. Creating a general-access API key requires the PagerDuty Admin or Account Owner role, and non-admins see only User Token keys.

Lena has two routes. She can ask someone with the Admin or Account Owner role to generate a general-access read-only key, which is the credential the Claude Tag PagerDuty connector calls for. Or she can use a User Token key, which also works with the connector. The catch is that such a key inherits that user's permissions, so Claude's access in PagerDuty would follow whatever Lena's account is allowed to do.